**I'm on a free Claude account. I figured that pasting a link for a summary would be cheap, since a URL is only one line of text. So why did my usage drop so much?**

The cost comes from the page behind the link. When you give Claude a direct link to a long article or document and ask it to analyze or summarize the contents, web fetch, the feature that pulls content from URLs you provide, retrieves the entire article into Claude's context window. On a free account, that can consume a significant portion of your usage limit, especially with lengthy content.

Summarizing a 10,000-word article, for example, uses substantially more of your context window than a regular web search query does.